A note-taking app lets users ask questions about files they have saved. Small files should be read whole, while big ones should be summarized, and the developer wants that choice made without an extra trip through the model.

With programmatic tool calling on the Claude API, Claude writes code in a code execution container (tool version `code_execution_20260120` or later) that calls your tools and branches on what an earlier tool returned. In this Python example, the code parses the file's metadata first and then picks a reader:

```python
path = "/tmp/example.txt"
file_info = json.loads(await get_file_info({"path": path}))
if file_info["size"] < 10000:
    content = await read_full_file({"path": path})
else:
    content = await read_file_summary({"path": path})
print(content)
```

A size below 10000 leads to `read_full_file`; any other size leads to `read_file_summary`. All three functions are custom tools that the app defines.